A freelance developer ran a moderation notebook on her laptop and got only two results per domain, while the published output shows a much longer table. She suspects that some data failed to download.

Nothing is missing. The evaluation cell of the Python notebook in the Claude Cookbook guide "Content policy enforcement with Claude" runs 2 samples per domain by default, to keep execution cheap:

```python
FULL = os.environ.get("RUN_FULL_EVAL") == "1"
PER_DOMAIN = None if FULL else 2
```

For the full 22-sample table across `ad_creatives`, `product_listings` and `ugc`, she can set `RUN_FULL_EVAL=1` in her environment or run `evaluation/run_eval.py`. The committed outputs come from a full run, which explains the difference she saw.

The notebook makes real API calls and needs an Anthropic API key. With defaults it takes roughly 10 to 15 minutes and costs about a dollar, and `RUN_FULL_EVAL=1` doubles that.